When an agent on the Claude API has to call tools many times to finish one task, waiting on the model between invocations adds to the total time. Removing those per-call round-trips shortens the end-to-end latency substantially. The way to remove them is to let Claude write code that makes the calls inside the Code Execution environment, instead of routing every single invocation through the model. This approach is the feature named Programmatic Tool Calling, or PTC.